Members can open Claude Code and Cowork wherever an Owner has switched them on, yet that access does not mean Anthropic's Business Associate Agreement (BAA) applies. In a Claude Enterprise organization with HIPAA enabled but the separate HIPAA configuration for local-mode Claude Code and Cowork not applied, Cowork sessions are uncovered. Claude Code sessions are uncovered too, unless the organization has one setting that only qualified accounts can get. That setting is zero data retention (ZDR) for Claude Code, and it brings the terminal and Claude Desktop's Code tab under the BAA.